**Product spec excerpt: a task intake form for a Claude Opus 4.8 coding agent**

**Background.** Coding agents fall into two styles. Interactive, synchronous agents take several user turns, while autonomous, asynchronous agents take one. Claude Opus 4.8's behavior and token usage can differ between them, and it tends to spend more tokens in the interactive style, chiefly from added reasoning after user turns. Our current product is interactive, and users often open with a vague line such as "fix the export" and add details later. Underspecified prompts delivered progressively like this tend to hurt token efficiency on Claude Opus 4.8, and sometimes the quality of the result.

**Proposal.** Replace the blank first message with a form whose fields are joined into the first human turn.

| Field | Sample entry |
|---|---|
| Task | Make the CSV export include archived orders. |
| Intent | The monthly totals should match the orders page. |
| Constraints | Keep the column order, and add no new dependencies. |

A clear, accurate, well-specified description up front helps maximize the model's autonomy and intelligence while minimizing extra token usage after user turns. It fits Claude Opus 4.8 well because the model is more autonomous than earlier ones.

**Accompanying changes.** The form supports one of three measures recommended for performance and token efficiency in coding products, namely requiring fewer human interactions. We will adopt the other two as well: ship an autonomous feature in the form of an auto mode, and run with the effort parameter (capability traded against speed and cost) at `xhigh` or `high`.